Automated safety monitoring is Anthropic's second defensive layer against misuse. The other layer is Claude's classifiers, which screen individual requests in real time, whereas automated safety monitoring looks for patterns of misuse across many requests. Through Enterprise Frontier Safeguards (EFS), Anthropic provides this monitoring without storing any customer data. The system instead analyzes data that is stored entirely on infrastructure the customer controls.